**Options that `prewarm()` rejects**

`prewarm()` in the TypeScript Agent SDK (alpha, v0.3.282 or later) refuses three session options. Its promise rejects if `options` asks for `resume`, `continue`, or `forkSession`. The reason is that `prewarm()` starts a spare, a Claude Code process launched before the session it will serve is known, and a spare has no session yet. It gains one only when `claim()` binds it later.